An events coordinator at a concert venue asks for a promotion that will reach "everyone" and both sell tickets and bring back old customers, and assumes the ad targeting will be configured for her. The marketing-campaigns skill of the merchant agent in Anthropic's commerce-agents repository narrows such a request. It tells Claude to give every campaign draft one audience intent and one measurable the draft is meant to move. These are passed to `stage_campaign`, the tool that holds a draft for approval, as the audience and the objective.

Audience and placement are written as intent, a description of who the campaign should reach and where. The targeting settings live in the host's system, the campaign tool of the business deploying the agent, so the skill tells Claude not to describe them as set.